**Q: I sent my eval suite as a batch and got fewer answers than I expected. How can I tell what happened, and did I pay for the missing ones?**

Read the batch's `request_counts` before you score anything. It counts how many requests ended each way, which shows when a run came back short. In the Python SDK:

```python
batch = client.messages.batches.retrieve(batch.id)
print(batch.request_counts)
```

One possible cause is expiry. A Batch API batch that isn't done within 24 hours expires, and an expired request costs nothing but has no answer. Batches usually finish within the hour. Making this check a fixed step before scoring tells you whether your score covers every case you sent.